A product manager who has a feature idea or a problem statement and needs a feature specification, or a product requirements document (PRD), can get one from Anthropic's product-management plugin. The command takes the feature or problem as its argument, which its metadata hints at:

```
argument-hint: "<feature or problem statement>"
```

It is invoked as `/write-spec $ARGUMENTS`. The skill behind the command is named write-spec, and it lives in the anthropics/knowledge-work-plugins repository on GitHub.